**Granting developer access: the keyword changes with the resource**

A Python helper that passes one shared role keyword to every Claude Admin API call would use the wrong name on some of them. For a person at organization level, whether an existing member or an invitee, the keyword is `role="developer"`. A new service account takes `organization_role="developer"`. Inside a workspace, both the keyword and the value change to `workspace_role="workspace_developer"`. Service account calls also require an `org:admin` OAuth token.

| Method under `client.beta.organization` | Role argument |
| --- | --- |
| `users.update`, `invites.create` | `role="developer"` |
| `service_accounts.create` | `organization_role="developer"` |
| `workspaces.members.add`, `service_accounts.workspaces.add` | `workspace_role="workspace_developer"` |